**Q: We keep our skills in the same GitHub repo our Claude Managed Agents session works on. I figured I'd still have to register each one by hand. True?**

Not for skills in the right directory. When a Claude Managed Agents session mounts a GitHub repository, it automatically discovers any skills in the repository's root `.claude/skills` directory. Discovery happens at session start, and the skills found are available to the agent for that session.

Check two things: the session must mount the repository, and the skills must sit in `.claude/skills` at the root of the repository. Loading skills from a GitHub repository this way was added on August 7, 2026.